**Worked example: fitting the cloud sessions into one day at Code with Claude Tokyo**

The agenda for Anthropic's Code with Claude event in Tokyo ran sessions in parallel on a main stage, on a breakout stage and in workshops, so an attendee had to choose among them. Consider a Japanese-speaking developer who wanted the keynote and all three cloud partner sessions. Many of the day's sessions were listed in Japanese, and the three cloud sessions were among them.

The morning posed no conflict. Check-in and breakfast started at 08:00, and the opening keynote filled 09:00–10:00 on the main stage, where Anthropic's Katelyn Lesse, Dianne Penn, Cat Wu and Angela Jiang were the scheduled speakers.

AWS came first among the partners. Kazuya Iwami's workshop, "AI with Claude on AWS: From code to orchestration", was set for 13:30–14:15. Lunch was listed for 12:30–14:00, so the workshop began half an hour before the lunch period ended.

Microsoft's session was also a workshop. Madoka Chiyoda and Nobu Tanahashi were to lead "Build AI agents using Claude in Microsoft Foundry" from 15:30 to 16:15.

Google Cloud's slot created the only clash among the three. "Building with Claude on Google Cloud", with Ivan Nardini and Kaz Sato, was a breakout stage session at 16:05–16:35, which overlapped the Microsoft workshop by ten minutes. The developer could leave the workshop early or miss the start of the Google Cloud talk, but the listed times did not allow both in full.

The one-day program ended with an evening reception scheduled for 18:00–20:00.